**Sorting by name crashes the script**

A language-learning app's Python script sorts Claude Enterprise costs by model name and fails when it meets `None`. The developer is tempted to drop those rows, which would lose real spending.

In Claude Enterprise Analytics API cost and usage reports, `null` marks unattributed rows. Grouped by `model`, usage or cost not tied to a model, such as code execution and some flat fees, has `model: null` and may have `context_window: null` too. Before November 1, 2026 (UTC), some of these rows carry `model: "no-model"` instead, and both values should be treated alike. Grouped by `product`, rows without a known product have `product: null`.

```python
def model_label(row):
    model = row["model"]
    return "Unattributed" if model in (None, "no-model") else model

rows.sort(key=model_label)
```

Any product-grouped view needs a similar label for `null`.